An analyst at a publishing house maintains an adoption dashboard for Claude Enterprise. Several editorial teams recently started working in the newer kind of project, yet the projects chart shows none of their activity.

The dashboard is calling the classic project usage endpoint, which reports classic projects and nothing else. The Claude Enterprise Analytics API reports the new projects experience, which is in beta for Claude Enterprise organizations, at a separate endpoint added on November 30, 2026:

```
GET /v1/organizations/analytics/projects
```

This endpoint gives daily usage for the new projects experience. To chart both kinds of project, the analyst keeps the existing call for classic projects and adds a call to this path for the new ones.